**Q: How many tools is too many for one MCP server?**

The tool-design reference in the `build-mcp-server` skill (`mcp-server-dev` plugin, anthropics/claude-plugins-official) gives guidance in three bands:

| Tool count | Guidance |
|---|---|
| 1–15 | One tool per action, which it calls the sweet spot. |
| 15–30 | Still workable, but audit for near-duplicates that could merge. |
| 30+ | Switch to search + execute, optionally promoting the top 3–5 to dedicated tools. |

So one tool per action suits small servers, and the design should change once the count reaches about thirty. The reference explains that the ceiling comes from context-window economics, since each tool schema costs Claude tokens on every turn, and is not a hard protocol limit.